For the #match-analysis Slack channel, an esports league's developer has been told to "put Claude on Opus," with no exact version named. He assumes that he must look up a full identifier first.

The `model` setting in the Claude Tag API (beta, Claude Enterprise organizations only) accepts either a model ID or a model line such as `opus`, provided that the organization can use it with Claude Tag. An Update Slack Channel request can be as short as this:

```json
{"settings": {"model": "opus"}}
```

The value is the default model for new sessions and for sessions that are already running.

One caution applies to monitoring. The API checks the model only when it is written. If the model changes later, responses keep returning the stored value, so seeing it in a response doesn't show that it would pass the check today.